Reading an earlier state of a Confluence page takes a version number, passed as the `version` query parameter on the call that fetches one page. The same call has a boolean `get-draft` option and accepts flags such as `include-labels`, `include-properties`, `include-operations`, `include-likes` and `include-versions`. In the Confluence Cloud v2 REST API, as Anthropic's confluence-api skill from claude-tag-plugins records it, that call is `GET /api/v2/pages/{id}`.

```
GET /api/v2/pages/{id}?get-draft=true
```